**`marketplace_id` path parameter**

`marketplace_id` is the string path parameter of the Claude API's Update Plugin Marketplace endpoint. It holds the ID of the plugin marketplace whose default installation setting is being set, and the ID starts with the prefix `marketplace_`, as in `marketplace_01HxQ3v9KpZ2mTn8RwLc4Ys7`. The marketplace must be the organization's own, because a member's personal one yields 403. This Plugins API method is for Claude Enterprise organizations only, not Claude Platform (Claude Console) organizations or those with HIPAA readiness enabled.

```
POST /v1/organizations/plugin_marketplaces/{marketplace_id}
```